"We picked our own bucket and clicked save, so everything lands there now, right?" asks an engineer building a freight-quoting tool. Not necessarily yet.

His workspace runs on Claude Models on Google Cloud (Anthropic managed) with the beta Enterprise Frontier Safeguards (EFS) newly turned on. He selected the company's bucket under **Sealed Safety Data storage**, the setting that chooses where the workspace's Sealed Safety Data is kept. Until that bucket selection takes effect, Sealed Safety Data might go to Anthropic-managed storage instead.

A Legacy Zero Data Retention (ZDR) arrangement doesn't remove this possibility. Organizations that have one face the same gap after saving. For that period, the engineer sends the workspace only test requests that hold no sensitive data, and he watches the bucket for newly arrived objects.